A technical lead at an industrial equipment maker has years of in-house engineering notes and finds general-purpose answers too generic for his field technicians. In late 2023 he asks whether a model on the company's Amazon cloud could be adapted to what his experts know.

Anthropic addressed this in its announcement of September 28, 2023, noting that it had recently shared plans to offer secure customization and fine-tuning of Claude models through Amazon Bedrock. The wording was in the future tense, so at that date the lead was looking at a planned offering. Anthropic said the technique optimizes Claude's performance with Amazon Web Services (AWS) customers' expert knowledge and proprietary data. Its stated purpose was to drive more relevant results while limiting the potential for harmful outputs. The engineering notes are the kind of expert knowledge and proprietary data that description refers to.